The InHeat Control plugin for Claude is made up of three components. The first is the Inheat Control connector, which connects to ai.inheat.hu. The second is a skill named "control", which covers how to answer questions with that connector and how to connect it. The third is the /project-health command, which gives a weekly health report for one InHeat project. The plugin is read-only and meant for InHeat customers in the European Union.